**A passing suite that proves too little**

Green tests in an eval of a Claude application show only as much as the tests cover. When coverage is not thorough, an incorrect solution can satisfy every test and be counted as a success. One direct experiment reveals the weakness: hand-write a solution that is wrong on purpose yet believable, run the tests on it, and verify that it is rejected. A test-based grader that accepts it is too lenient.